**An empty reply that still counted tokens**

A freelance developer, Alicia, estimates her client's consumption by counting the words in each prompt and reply. Her totals never agree with what the API reports, and one reply with no visible text still showed output tokens.

The Claude Messages API reports consumption in the `usage` object of each response. It covers billing and rate-limit usage, because Anthropic's API bills and rate-limits by token counts. These counts do not match one-to-one with the visible content. The API transforms a request into a format suitable for the model, and the model's output passes through a parsing stage before it becomes the response. As a result, `output_tokens` is non-zero even for an empty string response.

Alicia should drop the word count and record the fields of `usage`, such as `input_tokens` and `output_tokens`, from every response.